**Two dates in the EFS headers: which goes where?**

*My notes say 2026-10-01 and 2026-10-21, and I've lost track of which belongs to which header. Using cURL.*

The earlier date is part of the beta name, and the later one is the API version. For Enterprise Frontier Safeguards (EFS, beta) customer-owned storage, every cURL request to the Admin API sends `anthropic-beta: efs-2026-10-01` and `anthropic-version: 2026-10-21`, along with a bearer credential:

```bash
-H "anthropic-beta: efs-2026-10-01" \
-H "anthropic-version: 2026-10-21" \
-H "authorization: Bearer $ANTHROPIC_AUTH_TOKEN"
```

Note the `efs-` prefix on the beta value. The variable `ANTHROPIC_AUTH_TOKEN` holds an access token with the `org:admin` scope that belongs to an account with the admin role. Get a new token if a request comes back with a 401 error.